# How to Migrate from the "Explanatory" Output Style Setting

Claude Code's "Explanatory" output style setting is deprecated, and the Explanatory Output Style plugin replaces it. These steps cover the move.

**Step 1: Check whether the migration applies to you.** It applies if you previously used this setting:

```json
{
  "outputStyle": "Explanatory"
}
```

Installing the plugin instead gives you the same behavior, according to the plugin's README.

**Step 2: Find the plugin.** Anthropic keeps it in the `anthropics/claude-plugins-official` repository on GitHub, under `plugins/explanatory-output-style`. It recreates the deprecated style as a SessionStart hook, the means by which it adds its instructions when a session begins.

**Step 3: Weigh the token cost before installing.** The README carries this warning: "Do not install this plugin unless you are fine with incurring the token cost of this plugin's additional instructions and output." The warning names two sources of cost, the extra instructions that the plugin adds and the extra output.

**Step 4: Install the plugin.** Go ahead only if that cost is acceptable to you.

**Step 5: Start a session.** Nothing else has to be set up. After installation the plugin activates by itself at the start of every session, and no additional configuration is needed.